**How to turn a prompt evaluation result into an example for Claude**

A prompt evaluation scores the responses that a prompt produces, and its highest-scoring outputs make excellent examples. These steps move one of them into a Claude prompt, using a meal plan for an athlete as the task.

1. **Open the evaluation's HTML report** and look through the scores.
2. **Pick a strong response.** A 10 is ideal. If nothing reached 10, take the highest score you have.
3. **Copy both halves.** You need the input as well as the output, because the example is a pair.
4. **Introduce the example** with a plain sentence, so it is explicit what Claude is being shown.
5. **Wrap each half in XML tags**: `<sample_input>` for the input and `<ideal_output>` for the response.
6. **Explain why the output is good** in a short note after the closing `</ideal_output>` tag. This step matters whenever the reason is not obvious.

The assembled block looks like this:

```
Here is a example input with an ideal response

<sample_input>
[Input copied from the report]
</sample_input>
<ideal_output>
[Your example output here]
</ideal_output>

This example meal plan is well-structured, provides detailed information on food choices and quantities, and aligns with the athlete's goals and restrictions.
```

The block contains the three key elements of a prompt example: the clear introduction, the XML structure, and a concrete demonstration of the desired behavior. The closing sentence adds to their effect, because it helps Claude understand why that output counts as ideal as well as what to produce.